**Finding out what's wrong with your AWS resources before workspaces use them**

A list of things to fix is what Anthropic gives you after examining a new Amazon S3 bucket, its key, and the roles for Sealed Safety Data under Enterprise Frontier Safeguards (in beta). You pick the bucket for workspaces only once that examination passes. If the resources don't exist yet, choose **Terraform**, **CloudFormation**, or **Your own tooling** at **Create in AWS**; that step is unnecessary when its file was run earlier. The check itself starts from **Test setup** in the Claude Console's **Connect storage** dialog.